**Is there a ready-made hookify rule somewhere that nags about console.log, or do I have to write one myself?**

There is one you can look at. The hookify plugin, which lives in the GitHub repository anthropics/claude-plugins-official, includes an example rule file at `plugins/hookify/examples/console-log-warning.local.md`. It defines a rule named `warn-console-log`, which shows a warning when a `console.log` statement is being added. Hookify is a plugin for creating custom hooks without editing complex `hooks.json` files. Each rule is a lightweight markdown configuration file that defines a pattern to watch for and a message to show when that pattern matches, and the `warn-console-log` example follows that format.